Working with annotations in a Grafana Cloud stack from Claude involves `create_annotation`, `get_annotations`, and `get_annotation_tags`. Dashboard work has its own set of names: `get_dashboard_summary`, `get_dashboard_property`, `get_dashboard_panel_queries`, and `get_dashboard_by_uid`, along with `create_folder`. Both groups belong to the tool list that the Claude marketplace shows for the Grafana Cloud plugin.